`content` is the string field of a hillclimb `Turn`, a transcript entry in the state schema (v2) for the Claude API skill's eval reports, and its meaning follows the turn's `role`. System, user and assistant turns put markdown there. A `tool_call` turn puts the pretty-printed arguments there, and a `tool_result` turn the pretty-printed result. Both tool roles may also set the optional `name` field to identify which tool was involved.